# Decision Guide: Do You Need a Claude Skill, and Who Should Write It?

**Is a skill the right tool?**

Claude Skills suit cases where you want Claude to follow a specific workflow, tool or process each time a certain type of help comes up. The skill gives Claude a playbook to refer to, whether the job is formatting reports the company's way, handling data by your usual method, or pulling and analyzing CRM records.

Three broad purposes are a good match:

- *Capturing how your organization works.* A CRM automation skill can create contacts, update opportunities and maintain data standards.
- *Adding expertise that you don't personally have.* A legal contract review skill can evaluate agreements against standard terms, identify risky clauses and suggest protective language.
- *Combining skills.* Several skills can work together to handle a complex workflow.

Sprint planning, SEO content, music composition and report automation are further candidates, and so is a skill reviewer that evaluates another skill and suggests improvements to it.

**Which path should you take?**

| If you want | Choose |
|---|---|
| Full control over structure and implementation | Writing the skill files yourself |
| To describe your process naturally while Claude handles formatting and structure | Creating the skill through conversation with Claude |

The conversational path is open to anyone, whatever their technical background.

**Does a need for code force the manual path?**

It does not. Skills can contain scripts, which are executable code files that Claude runs to handle complex operations more reliably than instructions alone. In a conversation, Claude recognizes the tasks in your description that call for scripts and creates the code automatically, so you don't have to write it.